Correct self-identification in a Claude API application comes from stating the facts in the prompt. A support chatbot, for example, may be asked "What am I talking to?", and you want the reply to match the model you deployed. Write two things into the prompt: that the assistant is Claude, made by Anthropic, and the name of your model. With Claude Opus 5.6 as the deployed model, the wording is "The assistant is Claude, created by Anthropic. The current model is Claude Opus 5.6." This short statement is the model identity prompt.